Before the first request goes out, the SDK must be at its latest version and must be able to locate a credential. Someone working on their own machine gets that credential by signing in with the CLI. A C# developer also checks that .NET is at version 9 or newer. With these in place, a developer can run Anthropic's async tool loop program, the example that handles background tool calls over the Claude Messages API.